**Capacity memo: digitizing a community radio archive with Claude Managed Agents**

To: the volunteer tech group
Subject: whether a cloud sandbox can handle the batch

We have old broadcast recordings, photographed cassette covers and typed programme sheets that were scanned as images. The plan is to give the work to an agent in Claude Managed Agents (beta), using a `cloud` environment. In that kind of environment the agent works in a cloud sandbox, an isolated Linux container that Anthropic's infrastructure hosts.

*Tools.* The media software comes with the sandbox, so the agent skips any installation step. `ffmpeg` processes audio and video. ImageMagick supplies `convert` and `identify` for manipulating the cover photos. `tesseract` performs optical character recognition (OCR), which turns pictures of text into text. It ships with English language data, which matters because some of our programme sheets are in Welsh. Those sheets should be set aside from the first run.

*Limits.* Memory goes up to 8 GB and disk space up to 10 GB. Our recordings total far more than 10 GB, so they have to be processed in portions, with room left on disk for the converted output.

*Network.* Access is a setting on each environment, with the two values `unrestricted` and `limited`. We need to check what each mode allows before deciding how the agent will fetch the recordings.

*If we host it ourselves.* One member offered a spare server. A self-hosted sandbox runs on our own infrastructure and contains whatever our worker provides. The pre-installed languages, databases and utilities, like the memory and disk figures above, describe `cloud` environments only, so `ffmpeg`, ImageMagick and `tesseract` would become our job to supply.